A tutoring startup's developer, Sam, runs a math tool that sometimes gets called without the formula it is supposed to evaluate. He is tempted to invent a special result label such as "failed" for these calls.

The examples for `tools/call` in the Model Context Protocol (MCP), version 2026-07-28, handle it differently. A missing required argument is reported as a `CallToolResult` with `isError: true` and a text block that explains the problem:

```json
{
  "resultType": "complete",
  "content": [
    {
      "type": "text",
      "text": "Invalid arguments for tool calculate: Missing required property 'expression'"
    }
  ],
  "isError": true
}
```

The example for invalid tool input, a departure date that is not in the future, has the same shape. In both, `resultType`, which tells the client how to parse the result, is still `"complete"`. The failure is signaled by `isError`, and the message in `content` names what was wrong.